A developer on a real-estate listing writer was handed a key that a colleague generated in the AWS Console. He has `AWS_REGION` exported already, yet his Claude terminal commands are not going to AWS.

For Claude Platform on AWS, the Anthropic CLI (`ant` 1.42.0 or later) can use such a key in place of SigV4 signing with AWS credentials. He can set `ANTHROPIC_AWS_API_KEY`, or pipe the key to `--aws-api-key-stdin`.

```sh
export ANTHROPIC_AWS_API_KEY="<key-from-aws-console>"
ant auth status
```

His symptom fits the rule for what selects AWS in `ant`. The workspace ID selects it, the `--aws-region` flag selects it, and so does an AWS API key. The `AWS_REGION` variable alone does not. After he supplies the key, `ant auth status` shows whether AWS is the active credential.